`success`, `error` and `error_class` report the outcome on the `claude_code.tool.execution` span in Claude Code's OpenTelemetry traces (beta). `success` is `true` or `false`. On failure, `error` holds a category such as `Error:ENOENT` or `ShellError`, or the full error message when `OTEL_LOG_TOOL_DETAILS` is set. `error_class`, which requires Claude Code v2.1.268 or later, gives the category in identifier form: characters other than letters, digits and underscores become `_`, as in `Error_ENOENT`. It keeps the category even when `error` holds the full message.